## `.credentials.json.sealed`

`.credentials.json.sealed` is a folder in Claude Code's configuration directory on macOS. It contains an encrypted file with the tokens of in-app Google, Workforce Identity, and Entra ID sign-ins, which organizations set up in the Enterprise Admin Console. Claude Code keeps these sign-ins in its credential store, but on macOS the store holds only the key for that file. The file is deleted after 30 days without use. For in-app Workforce Identity sign-in, Claude Code stores the Google Cloud access token and the identity provider's refresh token, if one is returned, and not the ID token.